The recovery order for fallback credit (Claude Platform beta, header `fallback-credit-2026-07-01`) has three steps, each sent to another model after a refusal and each tried only when the previous one is rejected with a 400 error:

1. Continue the partial response, sending the refusal's credit token.
2. Resend the original request, still sending the token.
3. Resend the original request with no token.

Step 3 is skipped when server tools ran during the refused response, because a request with no token would run them again.